**Q: I'm new to this. If the commercial-legal plugin's reviews don't quite match how we negotiate, am I stuck with them?**

You aren't. The `cold-start-interview` skill in Anthropic's claude-for-legal repository closes by telling users that the practice profile, the file recording the team's playbook, gets better with use. According to that note, output that feels off usually points to a position to tune, and the output will tell you which one. You can also say "update my playbook to prefer X" or "change my escalation threshold to Y", and the relevant skill will write the change. The note ends with the skill's own estimate: "Ten minutes of setup gets you a working profile. A month of use gets you one that reads like you wrote it yourself."